The `user_id` placed in `POST /v1/organizations/users/{user_id}/sign_out`, a beta Admin API endpoint for Claude Enterprise, selects the member who gets signed out everywhere. It comes from a lookup by email address, and that match tolerates variants of the same address, so check that the response shows the right person first. After sending, handle a 503 by repeating the request until it returns 200. A 400 may carry `cannot_sign_out_primary_owner`.